**Let members create skills**, **Scheduled tasks**, **Let members add their own plugins**, and **Let members add their own connectors** are Claude for Government admin switches that decide what a Claude Desktop zip file move between computers can bring in. They cover skills, scheduled tasks, plugins, and local MCP servers, in that order. Each kind of data needs its own switch on, in addition to **Export and import between computers**, which allows the move itself.